**Q: If we start with skills in Git and later decide to upload some to our workspace, are we facing a rewrite? Also, can one repo hold more than one?**

No rewrite of the format is needed. Claude Managed Agents (beta) uses the same `SKILL.md` format for skills discovered in a mounted GitHub repository and for custom skills uploaded to a workspace.

One repository can carry several skills, each in its own directory under the root `.claude/skills`. For example, these paths define two skills, and the second ships a script:

```text
.claude/skills/code-review/SKILL.md
.claude/skills/release-process/SKILL.md
.claude/skills/release-process/scripts/run_checks.sh
```

When a task matches `release-process`, the agent reads its `SKILL.md`, including the scripts and resources that come with it.